Before handing an agent to her teammates, a game studio's tools programmer, Keiko, has two questions about several of its tools: is each one switched on, and what rule governs running it?

She can read both with the `anthropic_beta_agent` data source in the Anthropic Terraform provider, a public beta provider for Claude Managed Agents resources. Under `tools.agent_toolset_20260401.configs`, the `bash`, `edit` and `glob` entries each expose the same two read-only attributes. `enabled` is a Boolean. `permission_policy` has the type Attributes and is the permission policy for tool execution.

```
tools.agent_toolset_20260401.configs.bash.enabled            (Boolean)
tools.agent_toolset_20260401.configs.bash.permission_policy  (Attributes)
```

Replacing `bash` with `edit` or `glob` in those paths gives the matching values for the other two tools. Keiko's first question is answered by `enabled`, and her second by the nested contents of `permission_policy`.